**All domains** is a **Domain allowlist** option in **Organization settings > Capabilities** that should be changed before a Claude Enterprise organization applies the HIPAA configuration. If it is still selected at that point, the virtual machine that runs Cowork (local mode) shell commands reaches only `anthropic.com` and `claude.com` hosts, plus the OpenTelemetry collector if Cowork monitoring is set up. Entries in **Additional allowed domains** have no effect. An Owner avoids or undoes this by selecting a different **Domain allowlist** option.